An agent blocked by its network policy can propose a rule during the Discover (staging) phase of the openshell-policy quickstart in Anthropic's claude-quickstarts repository. The instructions for making such a proposal ship inside the sandbox image. They come from NVIDIA OpenShell's policy advisor guide, Apache-2.0 material in `openshell-skills/`, which the quickstart adds on top of the `../openshell` image to form its own image in `sandbox/`.